**My editing notes tend to be pretty fuzzy, more about feel than specifics. What has Descript said about how Claude handles that kind of direction?**

Descript, whose Underlord agent uses Claude Sonnet 4.5 as the self-serve default and Claude Opus 4.6 for enterprise customers as of January 2026, points to this as a strength. Aleks Mistratov, Descript's Head of AI Product, said: "We've found that Claude models do a better job converting very vague and high-level descriptions of taste into concrete edits that are holistically aligned with the user's intent." He added: "This produces more polished final videos with less required direction from the user." That is Descript's assessment, and it matters to the company because much of video editing comes down to taste.